**Q: Single-player agent: whose access does it use?**

Yours. Claude Academy's course Building Effective Human-Agent Teams describes a single-player agent as one that operates as an extension of the individual user. It has the credentials that you have, and it knows what you know. The course sets this against a multiplayer agent, which operates as itself, with its own identity and credentials, and whose access and tools the team decides on together. If the AI tool you are looking at acts under your sign-in, it matches the single-player description on that point.